**Building document mentions on MCP**

In a document mention feature, a user refers to a document and its content is added to the prompt automatically. For that to work, the client needs a way to retrieve the content on its own initiative. The Model Context Protocol (MCP) supports this with resources, which are read-only data endpoints on the server. Their main benefit is proactive fetching by the client, with no dependence on tools or complex interactions.